**My understanding is that Anthropic's cloud partners for Claude are Amazon's AWS, Google Cloud and Microsoft. Have I got the list right?**

Yes. Under the heading "Cloud partners," Anthropic's Claude partners page names three: AWS, Google Cloud, and Microsoft. Anthropic says that many of the world's leading companies access frontier Claude models on these platforms. The cloud partners appear on that page as their own category, distinct from the services and reseller partner directory, which covers the services partners and resellers who help businesses buy, deploy and build with Claude, and from the Powered by Claude directory, which lists businesses that use Claude in their products.